**My lead wants to know what we'll be able to hand over after running `/claude-api preserved-thinking-migration`. What do I tell her?**

Promise two final deliverables: the break profile and the changes. The workflow targets harnesses that lose `thinking` blocks on preserved-thinking models such as Sonnet 5.5 or Claude Fable 5.2, where editing earlier content invalidates later reasoning. It opens by settling the scope, the quality bar and a baseline. As it runs, it presents the break profile, the causes in ranked order and the measured result of each fix. That reporting is part of executing the workflow, so she can expect measurements alongside the code changes.